Built-in connectors are the servers that ship inside the Claude Desktop on 3P app. They are the Microsoft 365, web search, and GitHub servers. Other MCP servers, such as an internal search or ticketing server, aren't part of the app, and an administrator deploys them to users' devices as remote (HTTP or SSE) or local (stdio) managed MCP servers.